An operations analyst at a logistics firm has been asked which of the company's connectors saw use last Tuesday. She wants the figures broken out one connector at a time, and she wants to pull them from code.

The Claude API has an organization analytics endpoint for this, called Get Connector Usage. It returns usage per connector for a given day, which matches her question about a single date.

She sends a GET request to this path:

```
GET /v1/organizations/analytics/connectors
```

The endpoint uses cursor-based pagination, meaning results come back in pages and a cursor marks where the next page begins. Her script therefore has to follow the cursor from page to page to be sure it has collected every connector's usage for that day.